Ben, a systems administrator at a rural US school district, clicked the link in his approval email and reached the district's new Claude organization. The seats haven't opened yet, and he wonders whether he has to request the free plan separately.

He doesn't. In a Claude for Teachers organization, the step after approval is verifying the email domain. Ben adds the district's email domain, publishes the DNS TXT record shown on the page, and clicks Verify. This is why he needs access to the domain's DNS records. Once the domain is verified, seats open and the free Claude for Teachers plan applies automatically. The organization starts with a limit of 500 seats. From there, Ben moves on to setting up single sign-on (SSO) and automatic account creation.